**Checking before I update our clinic's notes: since `plain-language-letters` was retired, a substantive update to a client on their case now goes through the status skill rather than `/client-letter`. Correct?**

Yes. In the legal-clinic plugin of Anthropic's claude-for-legal repository, substantive client status updates moved from the deprecated `plain-language-letters` skill to the skill in `skills/status/`, run in its client-facing mode:

```
/status client
```

The split came with the plugin's v2 rebuild. `/client-letter [type]` took the routine side, meaning appointment confirmations, document requests and brief "we filed it" updates, while `/status client` handles updates with substance. The full workflow for client-facing status updates is in the status skill's own SKILL.md file.